A long conversation sometimes needs its old turns summarized, in the background or with the recent tail retained, without invalidating the thinking blocks in the turns that remain. On the Claude API, the append-only way to get this is to add `"compaction": {"type": "summarize"}` to a request. The feature is called on-demand compaction, and it is in beta under the header value `compact-2026-09-04`. Availability of this form varies by model and platform.